**After caching, I lowered effort on our Claude API agent. We're far cheaper than the original baseline, so that's a keep, right?**

The original baseline is the wrong reference here, since it serves only the first lever. If you kept the caching change, the effort change is measured against the configuration with caching on, so that the earlier saving isn't credited to it.

Re-run the eval that covers the traffic class the effort change touches, then read pass rate and cost per task together against that previously kept configuration. Cost alone can't decide it. Should the lower effort save money while giving back accuracy, it isn't an optimization: revert it and write down why.